During code review of a music-playlist curator, a teammate notices a new beta string in the requests to Claude Opus 5.5. It was added so that listeners see short notes between catalogue searches, and the teammate is curious how such a feature is classed for data handling.

The feature is progress updates, the notes that Claude writes between tool calls for whoever is watching. It is eligible for zero data retention, and the applicable endpoint is `/v1/messages` with `thinking`. One condition comes with that status: restrictions apply to Covered Models, so the eligibility should be read together with those restrictions for the model in use.

The request under review uses the Messages API beta, with these Python SDK arguments to `client.beta.messages.create`:

```python
thinking={"type": "adaptive", "display": "updates"},
betas=["thinking-display-updates-2026-08-18"],
```